Should an eval runner for a Claude app multiply tokens by prices itself? In the `/claude-api build-eval` workflow it should not; it records `model` and `usage` and stops there. Dollar figures come later, from the full viewer if it is on disk, or else from a calculation at reporting time that uses current model prices and counts cache writes at 1.25× input. Models missing from the full viewer's built-in table are covered by a `prices: {model_id: {in, out}}` map in `_state.json`. The resulting value is called `cost_usd`.